# How to get more detail from a scripted Claude Code run

Four environment variables matter when a program, rather than a person at a prompt, drives Claude Code.

**1. Use an output mode that carries the extra messages.** The variables in steps 2 and 3 require either the Agent SDK or three CLI flags together: `--print`, `--output-format stream-json`, and `--verbose`.

**2. Add session state to the stream.** With `CLAUDE_CODE_EMIT_SESSION_STATE_EVENTS=1`, the message stream gains `session_state_changed` messages, which carry the session's state.

**3. Measure startup.** On Claude Code v2.1.274 or later, `CLAUDE_CODE_EMIT_STARTUP_TIMING=1` attaches a `startup_timing` object to the first `init` message. The object holds the duration of each startup phase.

```bash
export CLAUDE_CODE_EMIT_SESSION_STATE_EVENTS="1"
export CLAUDE_CODE_EMIT_STARTUP_TIMING="1"
claude --print --output-format stream-json --verbose "List the failing tests"
```

**4. Decide what a resumed run does with a missing tool.** If you resume with `-p` and the session holds a deferred tool call whose tool isn't available, that call stays pending by default, and any prompt you send never reaches Claude. Set `CLAUDE_CODE_DROP_UNAVAILABLE_DEFERRED_TOOL=1` to discard the call instead. This option needs v2.1.319 or later.

**5. Choose whether plugins refresh mid-run.** In non-interactive mode, `CLAUDE_CODE_ENABLE_BACKGROUND_PLUGIN_REFRESH=1` makes Claude Code refresh plugin state at turn boundaries once a background install has completed. The refresh is off by default because it has a cost: it alters the system prompt in the middle of the session, which invalidates prompt caching for that turn.